Drafts saved locally instead of posted to a channel, and tracker files written to disk instead of read from a connected repository, are the fallback when no MCP servers (service connectors) are set up. Connecting Slack, Google Drive, SharePoint, Box, Intralinks or Datasite means configuring such servers in `.mcp.json`, at either the repo or the user level, and skills and agents check at runtime which ones exist. According to the README prerequisites of Anthropic's Corporate Counsel Plugin, these servers do not come bundled with it.